**Does the TypeScript client for Claude do SSE, or do I need to parse the event stream myself?**

The Anthropic TypeScript SDK supports streaming over Server-Sent Events (SSE). Add `stream: true` to an ordinary `client.messages.create()` call, await it, and iterate over the result with `for await`:

```typescript
const client = new Anthropic();

const stream = await client.messages.create({
  max_tokens: 1024,
  messages: [{ role: "user", content: "Write a haiku about rain" }],
  model: "claude-opus-5-6",
  stream: true
});
for await (const messageStreamEvent of stream) {
  console.log(messageStreamEvent.type);
}
```

With that flag set, the call gives you an async iterable of stream events instead of a finished message. Every pass through the loop hands you one event object, and this example prints each event's `type`.